A legal operations manager sets up drafting help for an in-house team and asks where it learns the team's view of a case and how the team likes its briefs written.

The brief-section-drafter skill, in the litigation-legal plugin of Anthropic's claude-for-legal GitHub repository, loads that context from one file:

```
~/.claude/plugins/config/claude-for-legal/litigation-legal/CLAUDE.md
```

Two things come from this file. One is the case theory, which each brief section should stay consistent with. The other is house style, the firm's own conventions for citation format, structure, tone and length norms. Loading this file is the first step the skill lists, before any drafting. If the manager wants to see which theory and style a draft was built on, this is the file to open.